**Q: I'm learning how the single-agent-loop-kit audit works. What are the "Prompt notes" in the support-desk example plan for?**

They prepare the fold step, in which a subagent's job moves into the main agent. In the support-desk example plan in anthropics/single-agent-loop-kit, from an audit dated 2026-10-08, "Prompt notes" records what that step will need from each prompt. It looks for four things: hard limits that belong in tools, persona to drop, instructions about other agents, and router rules that conflict.

There is one note per agent. For example, the orders prompt says "Do not speculate about delivery dates. That is the shipping team's job", which the plan marks as an instruction about another agent that goes away when orders and shipping merge.